For an onboarding wiki, a training coordinator wants a short description next to each service that new hires can use in Claude. His script crashes on the entries that an engineer added by typing in a URL.

The script reads List Connectors in the Claude API (`GET /v1/organizations/connectors`), which lists Connectors, the remote MCP servers an organization has added. A connector's `directory_connector` field holds the directory listing that it was added from:

```json
{
  "id": "id",
  "description": "description",
  "directory_url": "directory_url",
  "name": "name",
  "type": "directory_connector",
  "url": "url"
}
```

For a custom connector the field is null, which caused the crash. He tests for null before reading `description`; `installation_source` (`directory` or `custom`) also tells the two kinds apart.

The Connectors API is in beta, requires `anthropic-beta: ce-connectors-2026-09-16`, and is for Claude Enterprise organizations only, excluding Claude Platform (Claude Console) organizations and those with HIPAA readiness enabled.